**How to pick a way of showing agent activity to users**

An agent on Claude Managed Agents (beta) works in a session, a running agent instance that streams events such as messages, tool use and status updates. Three quickstart apps in the `anthropics/claude-quickstarts` repository present that activity differently, so begin with what your users need on screen.

1. **Users want to watch the work.** Study `managed-agents/chat-sdk`, a browser-based research analyst made with Vercel's Chat SDK. Tool calls appear in a live feed while the reply streams, and a conversation corresponds to one persistent session.
2. **Users want to approve commands.** Study `managed-agents/assistant-ui`, a spreadsheet analyst assembled from assistant-ui primitives. Before any bash command runs, an Allow/Deny gate appears inline. One reducer converts the session event log into messages and tool cards, and the thread list consists of sessions.
3. **Users want visual results.** Study `managed-agents/copilot-kit-ag-ui`, a personal finance assistant in a CopilotKit chat. Custom tools place interactive charts directly in the conversation. The AG-UI adapter for Claude Managed Agents gives each chat thread a managed session and streams the reply token by token.

After choosing, adapt the app through three platform features. Define your own agent, whose configuration is versioned and can be reused. Configure an environment to customize networking and sandbox settings. Use the session event stream to handle events and to steer the agent during a run.